To prove that the new restriction works, a developer on a parking-meter payments app slides the switch in the Claude Console, opens a terminal on an unlisted laptop, and calls the Messages API. The call succeeds, and she files a bug.

Nothing is broken. IP allowlisting (beta) rejects covered requests from addresses outside an organization's list, but turning on the **IP allowlist** toggle enforces nothing alone. The organization's behavior stays the same until she clicks **Save** and confirms. After that, changes can take up to 15 minutes to apply, so she should repeat the test once that window has passed and expect a 403 `permission_error`.

Claude Enterprise organizations can wait longer in some places: connections that are already open, the Office add-ins, and Remote Tools may pick up a change later.